**Catching a missing pair of quotes in a hooks file**

Leaving `${CLAUDE_PLUGIN_ROOT}` or another plugin path variable unquoted in a shell-form hook command is a mistake that Claude Code can detect for a plugin author. A warning is raised whenever such a variable appears outside quotes in a shell-form command within a hooks file, unless that hook's `shell` field is `"powershell"`. Wrapping the variable in double quotes is the fix. The tool that reports the problem is `claude plugin validate`, run from the shell.